**If I hit "Sign out everywhere" on a contractor in our Claude org, that only affects our workspace, correct? He also uses Claude with another company.**

No, it reaches further than your organization. Sign-in sessions and trusted devices belong to the person's account. So when you use "Sign out everywhere" (beta) on a member of a Claude Team or Enterprise plan, he is also signed out of any other organization or individual plan he uses.

He can sign in again right after, and in your organization he keeps his role, chats, and projects. Still, expect the interruption to show up in his work for the other company too, and let him know if the situation allows.